An IT administrator gets a ticket from a machine-learning engineer: "You added my dataset folder to the company's Claude Code configuration, but the health check still complains about my settings."

The complaint is the Claude Code warning, shown in `/status` and `claude doctor`, that sandbox allow entries are ignored because managed settings set `allowManagedReadPathsOnly` or `allowManagedDomainsOnly`. Under those locks, the `allowRead` or `allowedDomains` entries in the file that the warning names don't apply.

Nobody is required to act on this warning. The engineer took the right route: someone who needs those paths or domains, where the organization's managed settings set the lock, asks the administrator to add them to those settings. That step alone doesn't silence the warning, though. It stays until the entries are also removed from the named file, so the engineer should delete them there if she wants it gone.